Volunteer season is starting at a food bank, and its coordinator needs a sign-up sheet online. He knows what to ask people but would rather say it in a sentence than assemble fields by hand. Once replies arrive, he also expects to look people up, open attachments and fix mistakes.

The Cognito Forms plugin in the Claude marketplace covers that sequence. According to its listing, a user can describe the form they need and build it instantly. The listing says the user can then query submissions, pull files and documents, and make entry changes as responses come in.

For the coordinator, the first step is describing the sign-up form in Claude. The later steps happen there too, since the plugin is presented as a way to manage form data without leaving Claude. Setting up the connector takes Administrator access in his Cognito Forms organization.